# Briefing: Browser Limits of the Zoom Meeting SDK for Web

This briefing covers what the partner-built Zoom plugin, published in Anthropic's `anthropics/knowledge-work-plugins` repository, says about browser behavior in its Meeting SDK Web troubleshooting guide.

**Safari.** Users may find the screen share option missing. In Client View, one of the SDK's two views, screen sharing requires Safari 17+ together with macOS Sonoma. Two workarounds exist: adopt Component View, the other view, which works with earlier Safari, or instruct users to open the meeting in Chrome or Edge.

**Firefox.** Video issues on Firefox are attributed to the fact that it uses a different WebRTC implementation. The recommended order of work is to test in Chrome first and then adapt for Firefox.

**Mobile browsers.** Four features are not supported on mobile browsers:

- sending a screen share
- virtual backgrounds
- whiteboard editing
- remote control

The guide's remedy is to detect mobile devices and adjust the interface so that these buttons are hidden:

```javascript
const isMobile = /iPhone|iPad|iPod|Android/i.test(navigator.userAgent);
if (isMobile) {
  // Hide unsupported feature buttons
}
```

**Debugging on phones and tablets.** The same user-agent test decides when to start vConsole, the tool the guide recommends for mobile debugging:

```javascript
if (/iPhone|iPad|iPod|Android/i.test(navigator.userAgent)) {
  const vConsole = new VConsole();
}
```

General debug logging is switched on separately with `debug: true`, passed to `ZoomMtg.init()` in Client View or to `client.init()` in Component View.